A senior estimator likes two of the three parts in a customer's request and wants to pass on the third. He also wants assurance that the final call on each part remains with him.

Two per-line fields on the claude-for-manufacturing plugin's intake form cover this. `line_recommendation` is `bid` or `no_bid` for one line alone, and it may be null. It exists per line because lines in one RFQ (request for quote) often deserve different answers.

The decision itself is a separate, required field, `line_bid_decision`, with the values `draft`, `confirmed` or `declined`. Only an estimator moves it. The `quote-build` skill quotes a line only when its decision is not `declined`. To leave the third part out of the quote, the estimator sets that line's `line_bid_decision` to `declined`.